The local and remote session endpoints of the Claude Enterprise Compliance API leave out two kinds of data. They return no host and device metadata, such as terminal type or workspace paths, and they return no token usage or cost. OpenTelemetry logging, the alternative available for Cowork and Claude Code, supplies both kinds. For token usage and cost there is one more route, the Claude Enterprise Analytics API.